**If I self-host Claude Managed Agents sandboxes, do I have to host memory stores too? I noticed files under `/mnt/memory/` and wondered whether that's the real store.**

Anthropic hosts the memory stores, version history included, even when the sandbox is yours. What you see under `/mnt/memory/` is a working copy.

In self-hosted Claude Managed Agents (beta), when a session attaches a memory store, the worker holds that copy in your sandbox for as long as it serves the session and syncs changes back to the hosted store. A store attached as `read_only` is the exception, since nothing is uploaded from it. Once the worker is done with the session, it deletes the local copy.